Accuracy lost to old prompting habits can be recovered by deleting them. On Claude Opus 5, Anthropic saw between 7 and 11 points of accuracy return for each of three removals, measured on 44 deterministically graded support tickets with one legacy pattern per system prompt. A developer who has moved an older prompt to Claude Opus 5 can check for these three during a prompt audit: a hand-rolled scratchpad, rules that contradict one another, and the retired thinking setting.